Getting started with Terraform on Claude Platform on AWS begins in the AWS Console, where you create your first workspace. Once it exists, look up its ID and note which AWS region it belongs to. Those two values go into the Anthropic Terraform provider's `provider "anthropic"` block alongside `platform = "aws"`: the ID in `workspace_id` and the workspace's region in `aws_region`.